**How to Word Status Labels for a Claude Managed Agents Dashboard**

An operations dashboard has to turn session state into short labels, and a careless label can claim more than the status supports. A Claude Managed Agents session reports one of four statuses, which can be worded as follows.

**`running`: "Working."** The agent is actively doing work.

**`rescheduling`: "Rescheduling."** The session hit a retryable error and is ready to be picked up by the orchestration system. Avoid wording that sounds final, because it is the other kind of error, the unrecoverable kind, that ends a session as `terminated`.

**`idle`: build the label from `stop_reason`.** One label cannot cover this status, because three situations share it. The `stop_reason` attached to the idle state explains why the agent stopped, so use it to pick among these:

- "Ready for input" when the agent awaits a `user.message`
- "Needs a response" when it is blocked on a `user.custom_tool_result` or `user.tool_confirmation`
- "Budget cap reached" when the session paused at its budget

**`terminated`: "Ended," until you know more.** The session is unusable and the state cannot be reversed, yet a completed session and one stopped by an unrecoverable error both land here. Fetch the session, then refine the label to "Completed" or "Failed."

**Errors: use a separate indicator.** The status field has no error value to map. Drive an error badge from `session.error` events, which appear in the session's event stream. A dashboard fed by status values alone never receives those events.